Reading Plugin shares in a child organization is possible with a key that was created for all of a parent organization's linked organizations and has the `read:org_audit` or `read:compliance_org_data` scope. The caller names the child by UUID or by `org_`-prefixed ID in the `organization_id` query parameter of List Plugin Shares, `GET /v1/organizations/plugins/{plugin_id}/shares`, in the Claude Enterprise-only Plugins API of the Claude API. A 400 results when the value matches neither form. A 404 results when the organization is not a child of that parent or does not have the Plugins API available.